To hold each session to three open dynamic workflow runs on a self-hosted Claude Managed Agents server, an operator lowers the open-run limit from its default of `10` to `3`. A fourth run is then refused by the server while three are open. Any value from `1` to `10` is valid, which means no configuration allows an eleventh open run in one session. The limit is named `workflows.max_open_runs`, and its environment variable is `CMA_WORKFLOWS__MAX_OPEN_RUNS`.